A researcher wrote a Claude Code hook that saves the result of each web lookup into his notes as a short summary. On his own machine the entries have turned into whole pages of text, while a colleague running the same hook through Amazon Bedrock still gets tidy answers.

The hook is a `PostToolUse` hook that parses the `WebFetch` result, and that result depends on who made the call. When the built-in `web-fetch` subagent fetches the page, the result is the page text. When Claude calls WebFetch itself, the result is an answer to Claude's question about the page.

The researcher is signed in with a claude.ai account on v2.1.287 or later, so his session can use the subagent. On Bedrock it is off. He should write the hook to handle both page text and answers.